When the user ID of an organization member is known and only that one member is needed, Anthropic's organization API can fetch the member directly. The call is a GET request to `/v1/organizations/users/{user_id}`, where `{user_id}` stands for the member's ID. Anthropic names this operation Get User, as distinct from List Users, which lists the organization's members.